A photographer-turned-developer, Diego has a ready-to-run build of his image-processing Model Context Protocol (MCP) server. So far he has shared it from his personal website, and he wants to know where the file should live for a proper listing.

MCPB is the MCP Registry's package type for prebuilt artifacts like this. The registry (currently in preview) supports MCPB artifacts hosted via GitHub or GitLab releases at present, so Diego attaches the file to a release. In `server.json`, which describes the server, he uses `"registryType": "mcpb"` and gives the download URL as `identifier`:

```json
{
  "registryType": "mcpb",
  "identifier": "https://github.com/username/image-processor-mcp/releases/download/v1.0.0/image-processor.mcpb",
  "fileSha256": "fe333e598595000ae021bd27117db32ec69af6987f507ba7a63c90638ff633ce",
  "transport": {
    "type": "stdio"
  }
}
```

The URL must contain "mcp", and `fileSha256` is required. The hash shown belongs to the example, so Diego computes the SHA-256 of his own file.